Analytics and Config are pages in the Claude for Government organization admin portal that both work across the whole organization. Analytics is for reviewing requests, tokens and top users over time. Config is for adjusting product settings for everyone in the organization, for example which products members get.